Ingrid, a QA engineer, is setting up a repeating Claude Code job on a stubborn test suite. She would like it to end in either of two ways: with one word if everything passes, or with another word if it cannot get further.

The Ralph Loop plugin does not support this through `--completion-promise`, the option that sets the phrase signalling completion. That option uses exact string matching, so it cannot serve multiple completion conditions such as "SUCCESS" versus "BLOCKED".

For that reason the plugin's README says to always rely on `--max-iterations` as the primary safety mechanism. That option stops the loop after a set number of iterations:

```bash
/ralph-loop "<prompt>" --max-iterations <n> --completion-promise "<text>"
```

Ingrid picks one phrase for success and lets the iteration limit end the loop in the blocked case.